**Q: Building an allowlist of agents on our authorization server. Which claim in the grant from a self-hosted Claude Managed Agents deployment should be the lookup key?**

Use a pair of claims: `iss` and `agent_id`. In a workload authorization grant (the JWT that the deployment signs and trades for an access token), those two together must name an agent that the deployment's operator listed for you. Ask the operator for that list and reject any grant whose pair isn't on it. Two tempting shortcuts are wrong. The `sub` claim can change, so it isn't a stable key. A claim that several agents share can't tell them apart, so it can't identify the caller either. Repeat the lookup on every request.